December 16, 2026 and January 8, 2027 are the two dates on which access to the standalone Claude Science desktop app ended. Which one applied came down to the plan. The December date covered four plans, namely Pro, Max, Ultra and Team, while the January date covered Enterprise plans only. With the app closed, Claude Science lives in Claude.